**Q: Which webhook event does the Zoom plugin's sample Team Chat bot handle, and how does it decide what to do next?**

The sample bot in the Zoom plugin of Anthropic's knowledge-work-plugins repository handles `bot_notification`:

```javascript
case 'bot_notification': {
  const { toJid, cmd, accountId } = payload;
  const llmResponse = await callClaude(cmd);
  const intent = parseIntent(llmResponse);

  if (intent.type === 'create_meeting') {
    await handleCreateMeeting(toJid, accountId, intent);
  } else {
    await sendTextMessage(toJid, accountId, llmResponse);
  }
}
```

It reads `toJid`, `cmd` and `accountId` from the payload, passes `cmd` to the language model with `callClaude(cmd)`, and runs `parseIntent` on the reply. When `intent.type === 'create_meeting'`, it calls `handleCreateMeeting`. Any other result sends the model's reply through `sendTextMessage(toJid, accountId, llmResponse)`. Note that the sample's system prompt asks for a JSON key named `intent` while this check reads `type`, so the two names need aligning.